**Onboarding a teammate to a gym booking bot**

A junior developer inherits a chat assistant that checks class availability for a fitness studio. She has read the loop code twice and still can't picture what travels between the app and Claude when a member asks about the evening yoga class. Her whiteboard sketch has one arrow out and one arrow back.

Anthropic's example "Reading the requests of a Messages API tool loop" is made for this gap. A tool loop is the exchange through which an application and Claude get a tool call done, and in the example, one tool call has two requests behind it, each with its response. The example follows both requests and both responses field by field. She can redraw her sketch with two round trips, then lay the bot's availability check beside the walkthrough and compare the fields in order.